**Which Claude plan limits can usage credits get me past?**

*If I turn on usage credits on Max, do they only help with the five-hour limit, or also when I run out of Fable for the week?*

They help with both. Usage credits let you keep using Claude with your plan after you reach a limit, and the limits involved depend on the plan:

- **Pro:** the five-hour session limit or the weekly limit.
- **Max:** the five-hour session limit, the general weekly limit, or the separate weekly limit for Fable.
- **Ultra:** the general weekly limit or the separate weekly limit for Fable.

With usage credits turned on, Claude Code can spend them too. Settings > Usage is where you turn them off.